**F2 and Shift+F10 on a doc tab in Claude Docs**

F2 renames a doc tab, which is one of a doc's own tabs, when pressed in the list of doc tabs that Claude Docs shows beside the text. Renaming with F2 works in a doc you can edit. Shift+F10 in that same list opens a doc tab's menu, and on a Mac laptop the combination is Fn+Shift+F10. To get to this list from the keyboard, press Tab from the doc's toolbar.